**Jackson Databind and schema class declarations in the Claude Java SDK**

Jackson Databind (`com.fasterxml.jackson.databind`) is the library that the Claude Java SDK uses to deserialize structured outputs JSON responses into instances of your classes. Jackson can't instantiate non-static inner classes. Schema classes therefore need to be declared either at the top level or as `static` nested classes, as in this nested declaration:

```java
static class BookList {
    public List<String> books;
}
```